**Better model self-recovery while keeping client compatibility in MCP**

An author of a Model Context Protocol (MCP) server who wants models to recover from bad tool arguments, and who also needs the server to keep working with all existing clients, can get both from one practice. The server reports input validation failures in the tool result with `isError: true`, the form known as a Tool Execution Error, rather than as a JSON-RPC Protocol Error. Both benefits are claimed for this practice by SEP-1303, a Final proposal created 2025-08-05 and kept as a historical record that omits subsequent protocol changes.